Compaction, in its server-side form, is the main approach to context management on the Claude API. It is meant for two kinds of workload: agentic workflows and long-running conversations. Both keep growing as turns are added and will eventually approach the context window limit, the cap on the text a Claude model can reference while it responds.